An audit or compliance key that lists plugins successfully still cannot check a marketplace's content ahead of connecting it. In the Claude Enterprise Plugins API, `read:org_audit` and `read:compliance_org_data` stop at the `GET` endpoints: they leave out every write, and they leave out marketplace validation too. To run the validation, the key needs one of the two plugin-specific scopes. It does not matter which one, since `read:plugins` and `write:plugins` both include it.